`slack_channels.create` in the Claude Tag API (beta, Claude Enterprise only) can be called for a Slack channel that is already set up for Claude Tag, Claude's Slack teammate feature. In that case the request replaces the settings that it sends and keeps the others. On an existing channel, this Python call overwrites the stored `instructions` and leaves the remaining settings in place:

```python
client = anthropic.Anthropic()
client.beta.organization.claude_tag.slack_channels.create(
    slack={"workspace_id": "T01ABCD2EFG", "channel_id": "C05HJKL6MNP"},
    settings={"instructions": "Answer in the language of the question."},
)
```